Fourteen tools appear on one Claude marketplace listing for sellers to US state and local government. Three names begin with "search": search_rfps, search_signals and search_vendor. Three begin with "get": get_contacts, get_workspace_signals and get_signal. Two begin with "find" (find_nearby_agencies and find_vendors) and two with "list" (list_alerts and list_digest_workspaces). The remaining four are account_details, create_alert, delete_alert and discover_contracts. The listing that names this set of tools is Civic IQ.